Fallback credit has a matching-request rule. The feature, in beta on the Claude Messages API, returns a token with a refusal, and a retry on another model that sends the token is billed as if the conversation had been on that model from the start. To redeem the token, the retry must repeat three things from the refused request exactly: the prompt, the tools, and the thinking blocks.